**The `actor` object in per-user cost rows**

`actor` identifies the user to whom a row's cost is attributed in Get Per-User Cost (`GET /v1/organizations/analytics/user_cost_report`), a legacy endpoint available on Claude Enterprise plans. Its schema is `BetaAnalyticsUserActor`, and its `type` is always `"user_actor"`. The object carries four more fields: `user_id`, the tagged user ID; `email_address`, a string or null; `name`, a string or null; and `deleted`, a boolean.